**Q: I mirror sessions to a `SessionStore` and want a UI that tails the transcript live, but entries only show up once the turn ends. Can the Python SDK write sooner?**

Use the `session_store_flush` option on `ClaudeAgentOptions`, added in version 0.1.73 of the Claude Agent SDK for Python. It takes `"batched"` or `"eager"`. With `"eager"`, the transcript mirror delivers frames to `SessionStore.append()` in near-real-time instead of waiting for the end-of-turn flush.

```python
from claude_agent_sdk import ClaudeAgentOptions

options = ClaudeAgentOptions(session_store_flush="eager")
```

Add this to the options that already configure your store. Besides live-tailing UIs, eager flushing enables cross-process resume and crash-durability use cases.